**Q: How do I see when Anthropic uses our encryption key?**

Look in your cloud provider's audit logs. When an organization enables customer-managed encryption keys (CMEK) for Claude, it provisions a key in its own AWS KMS, Google Cloud KMS, or Azure Key Vault, and every operation Anthropic performs with that key is recorded in the audit logs of that cloud provider.

If your key is in Google Cloud KMS, for example, the record of Anthropic's key operations is in your Google Cloud audit logs. The same holds for AWS and Azure with their respective logs. The record covers all of Anthropic's operations with the key, not a selection of them. CMEK is available to eligible organizations on Enterprise plans and the Claude Platform.